`client.beta.memory_stores.memory_versions.retrieve` accepts a version ID as its first argument and the store ID as `memory_store_id`, and returns that one memory version. In Claude Managed Agents memory stores (public beta), a memory version is the immutable `memver_...` snapshot recorded when a stored text file changes. The snapshot's text is available as `version.content`, unless the version has been redacted, which clears that field. Python SDK:

```python
version = client.beta.memory_stores.memory_versions.retrieve(
    version_id, memory_store_id=store.id
)
print(version.content)
```